Two numbers appear in Blackthorn's description of how many tools its Salesforce events server offers Claude: "over 100 available tools" in the headline of the Claude marketplace listing, and 94 tools across the event lifecycle in the text about connecting. The figure of 94 is given as what Claude receives once a user connects through Salesforce OAuth 2.0 + PKCE, the authorization method of Blackthorn Forge MCP.